To come across as a light suggestion rather than a boxed warning, the follow-up questions Claude places at the end of a substantive answer are kept visually bare. HTML, emoji, headings, blockquotes and any extra framing are all ruled out, which leaves plain text. These formatting limits are specified by the discernment-nudge skill, which Anthropic publishes in the anthropics/skills repository on GitHub and which calls the list of questions a nudge.